A Lisbon tile shop's design assistant calls `eu.anthropic.claude-sonnet-5-5` on Amazon Bedrock's `bedrock-runtime` endpoint. The developer plans to try Claude Sonnet 5.6 by bumping the last digit and leaving the rest alone.

The resulting inference profile ID isn't in Anthropic's table. Six models have no `eu` routing prefix there: Claude Opus 5.6, Sonnet 5.6, Fable 5.1, Fable 5, Mythos 5.1 and the deprecated Opus 4.1. Claude Sonnet 5.6 is listed with `global` and `us`, so a trial would use `global.anthropic.claude-sonnet-5-6` or the `us` form, which changes where AWS routes the request.

Every other model in the table takes `eu`, among them Claude Fable 5.2, Mythos 5.2 (limited availability), Opus 5.5, Sonnet 5.5 and the deprecated Opus 4.5. AWS adds prefixes over time, so its Anthropic model cards may show more.